A backend developer at a furniture retailer submitted hundreds of product-description prompts to Claude in one bulk job. He can see that the job exists, but the object he fetches shows only status, timestamps and counts. The descriptions themselves are what he needs.

With the Message Batches API, which handles large volumes of Messages requests asynchronously, the answers come from a separate call. In the Anthropic Python SDK he iterates over `client.beta.messages.batches.results(batch_id)`, which yields one item per request. The Claude Cookbook batch processing example (October 8, 2024) makes this call only after checking that the batch's `processing_status` equals `"ended"`:

```python
import anthropic

client = anthropic.Anthropic()
batch = client.beta.messages.batches.retrieve(batch_id)

if batch.processing_status == "ended":
    for result in client.beta.messages.batches.results(batch_id):
        print(f"Result for {result.custom_id}:")
        print(f"Status: {result.result.type}")
```

His script follows the same order: retrieve the batch, confirm that it ended, then loop over the results.